**Q: Which errors make the Claude apps gateway try the next upstream?**

It fails over to the next provider in `upstreams` on `5xx`, `429`, `401`, `403`, `404`, or a timeout. Failover on `404` needs gateway v2.1.198 or later. Other `4xx` errors don't trigger it, because they're attributable to the request.

There are two exceptions:

- A `429` from an upstream with `forward_user_identity: true`, when the request carried the developer's email.
- A `403` from Amazon Bedrock to a request carrying a user profile ID, for a reason other than the gateway's AWS credentials or Bedrock IAM permissions. This exception requires gateway v2.1.348 or later. Check whether Anthropic has restricted or banned that user profile.

In both cases the developer receives that upstream's response.